Part 2 of the cold-start interview, the one-time setup skill in Anthropic's legal-clinic plugin, covers jurisdiction. It records three things from the professor: the state, the primary county or district court or courts where cases most often land, and any local rules or standing orders that diverge from state defaults. Four commands use the answers: `/draft`, `/research-start`, `/memo` and `/deadlines`. The skill explains that jurisdiction determines filing formats, research scope and default deadline calculations.